**Why empty package lists appear after creating an environment**

Asking for only pandas and numpy via `"packages": {"pip": ["pandas", "numpy"]}` in a Claude API call to the beta `POST /v1/environments` endpoint still produces a response that covers Ubuntu/Debian, Rust, Ruby, Go, Node.js and Python packages. In the reference example, `apt`, `cargo`, `gem`, `go` and `npm` each show `[]`, while `pip` holds the two requested names. All six lists live in the object tagged `"type": "packages"` at `config.packages`.